**Q: I've got quarterly records loaded as Python dicts, with more fields than I want in the spreadsheet. How do I hand them to Claude's Excel Skill?**

Put the data in the prompt as JSON. The Claude Cookbook notebook "Claude Skills for financial applications" (October 15, 2025, Anthropic Python SDK 2.0.0 or later) feeds the `xlsx` Skill by calling `json.dumps(..., indent=2)` inside an f-string. It filters each record to five fields first: quarter, revenue, gross_margin, customer_count and churn_rate. A shortened version of its prompt, where `quarterly_metrics["quarters"]` holds the records:

```python
excel_pipeline_prompt = f"""
Create a table with these quarterly metrics for 2024:
{
    json.dumps(
        [
            {
                k: v
                for k, v in q.items()
                if k in ["quarter", "revenue", "gross_margin", "customer_count", "churn_rate"]
            }
            for q in quarterly_metrics["quarters"]
        ],
        indent=2,
    )
}
"""
```